After a disk failure, a plant nursery's wholesale ordering app was restored from yesterday's database backup. Buyers whose Claude logins had been renewed since that backup now can't be renewed, and the developer is tempted to keep resending the saved tokens.

Resending is risky. With signing in with Claude, a Beta Service, refresh tokens rotate: each refresh response contains a new `refresh_token`, and the one it replaces stops working at once, with no grace period. The backup holds tokens that later responses already replaced. Sending a replaced token again might also end the person's newest tokens.

The same hazard arises when two refreshes for one person overlap, since the second carries a token that the first has just replaced. The ordering app should send one refresh at a time and save the new `refresh_token` before starting another.